Hana's nightly job at a publishing house tries to pull the same day's Claude usage per employee and keeps failing. Numbers she saved earlier in the week also no longer quite match a fresh pull.

Both symptoms follow from how `date` works on List User Activity (`GET /v1/organizations/analytics/users`, beta organization analytics in the Claude API, for Claude Enterprise organizations with a `read:analytics` key). The parameter picks one UTC day in YYYY-MM-DD format, and nothing before 2026-01-01 is accepted. Data typically lags by one day, though the lag varies by query; when a date is too recent, the error names the latest day available, which Hana's job can retry with. Figures may also be revised by a few percent over the following days, so she should refetch recent days rather than treat the first result as final.

```http
GET /v1/organizations/analytics/users?date=2026-05-20
```